**How late can I cancel Claude Pro without paying again?**

*Renewal is coming up. What's the cutoff?*

Cancel at least 24 hours before your next billing date. That deadline applies to Claude Pro, Max, and Ultra subscriptions, whether you signed up on the web, in Claude Desktop, in Claude for iOS, or in Claude for Android. Leaving it until the billing date itself misses the cutoff for avoiding the charge for the next billing period. Cancelling earlier doesn't shorten your access: the cancellation takes effect when the current billing period ends, and your paid plan stays usable until that point. Make the cancellation on the same platform where you subscribed.